# Review of a proposed Integrations configuration

A new Claude for Government tenant administrator drafted these values for the Integrations category of the admin portal's **Config** page, with a stated reason for each.

| Setting | Draft value | Author's note |
| - | - | - |
| **Web search** | Off | "Keeps Claude off the web." |
| **Web fetch** | Default | "Assumed to match search." |
| **Shell commands** | Off | "Only affects Code." |
| **Terminal panel tools** | On | "Sandboxed, and developers want it." |
| **Auto mode** | Default | "Members can opt in." |

**Web search and Web fetch.** Off is already the default for search, and enabling it later will require acknowledging a short description of how search works. The fetch note is mistaken. **Web fetch** defaults to on, so Claude could still fetch web pages in Claude Desktop and Claude Code. Both settings cover those two products.

**Shell commands.** This setting is on by default and applies to Claude Desktop as well as Claude Code. Turning it off also disables **Advanced file analysis in Chat**, the feature that lets Claude run code in a sandbox for data analysis.

**Terminal panel tools.** The draft has two problems here. Commands that Claude runs in the Terminal panel of Claude Desktop's Code tab run as the user outside of Claude's sandbox. Also, turning off **Shell commands** turns these tools off, so On would accomplish nothing in this draft. Even with both on, Claude Desktop 4.23118.0 or later on macOS and Linux limits Claude to reading the panel in local sessions wherever **Allowed network hosts** or **Allowed workspace folders** restricts access.

**Auto mode.** The default is **Blocked**, so members of Claude Code and Claude Desktop cannot switch to it. The setting takes effect once the agency has the **Claude Code** section on the **Config** page.